**`latest_version_id` on a `BetaSkill` object**

`latest_version_id` is a string field of the Claude API's `BetaSkill` object, the object returned by the beta Create Skill endpoint (`POST /v1/skills`). It holds the ID of the newest Skill Version, and this is the version that `latest` references resolve to. The field is always set, because every Skill holds at least one version, including a Skill that has only just been created.